# Helm and Docker Compose side by side: checking a Claude Enterprise MCP tunnel

Both deployment types of an MCP tunnel in Claude Enterprise answer the same two questions from logs: did Anthropic accept the tunnel client's connect token, and did a test call reach the proxy? The commands differ. Research preview tunnels need release 3.0.0 or later for them to apply.

**Context.** Unless a step says otherwise, Helm commands assume `values.yaml` and the name `mcp-tunnel`, while Docker Compose commands run in the install's deployment directory. An install with a different name puts that name wherever `mcp-tunnel` appears. Argo CD and `kubectl apply` (Kustomize included) use the Helm instructions wherever the tool has none of its own.

**Connection on Helm:**

```bash
kubectl -n mcp-tunnel get pods -l app.kubernetes.io/component=gateway
kubectl -n mcp-tunnel logs -l app.kubernetes.io/component=gateway -c tunnel-client --prefix --tail=-1 |
  grep -E "relay authenticated|at capacity"
```

**Connection on Docker Compose:**

```bash
docker compose logs tunnel-client | grep -E "relay authenticated|at capacity"
```

In both cases you want `relay authenticated` lines that name your routes and no `at capacity` line. Helm adds one expectation: every pod reads `2/2` in the `READY` column. That column also gives Helm an exception. An `at capacity` line normally sends you to troubleshooting for a tunnel at capacity, but an older line from a Helm pod showing `2/2` does not. Docker Compose has no such exception.

**Test call on Helm**, run within 2 minutes after Claude uses one of the connector's tools:

```bash
kubectl -n mcp-tunnel logs -l app.kubernetes.io/component=gateway \
  -c mcp-proxy --prefix --tail=-1 --since=2m | grep "request completed"
```

**Test call on Docker Compose**, with the same deadline:

```bash
docker compose logs --since 2m mcp-proxy | grep "request completed"
```

Note the flag spelling: `kubectl` is given `--since=2m`, and `docker compose` is given `--since 2m`.